The Resume Generator is a demo in the anthropics/claude-agent-sdk-demos repository, kept in the `resume-generator` directory. It is built on the Claude Agent SDK and uses web search capabilities to generate professional resumes. Given a person's name, it looks up that person's professional background online and turns what it finds into a resume document.